A team running a news digest app wants a dashboard of how often Claude looks things up online or retrieves a page. Their workaround is to guess from the wording of each answer.

The Claude API already reports this. When the web search tool or the web fetch tool runs, the response's `usage` object includes `server_tool_use` next to the token counts. A response with one web search looks like this:

```json
{
  "usage": {
    "input_tokens": 105,
    "output_tokens": 6039,
    "cache_read_input_tokens": 7123,
    "cache_creation_input_tokens": 7345,
    "server_tool_use": {
      "web_search_requests": 1
    }
  }
}
```

For web fetch, the counter has a different name:

```json
{
  "usage": {
    "input_tokens": 25039,
    "output_tokens": 931,
    "cache_read_input_tokens": 0,
    "cache_creation_input_tokens": 0,
    "server_tool_use": {
      "web_fetch_requests": 1
    }
  }
}
```

The dashboard can log `usage.server_tool_use.web_search_requests` for searches and `usage.server_tool_use.web_fetch_requests` for fetches, straight from each response.